**Using a US Government cloud with the Microsoft 365 connector**

Organizations on a US Government Microsoft cloud must supply their own app registration to use the Microsoft 365 connector in Claude Desktop on 3P (third-party). They then point sign-in and Graph at the right cloud with `us-gov-high` or `us-gov-dod`; commercial tenants choose `global`. The value belongs in the `azureCloud` attribute of the `managedMcpServers` entry whose `server` is `microsoft365`.

```json
{
  "server": "microsoft365",
  "azureCloud": "us-gov-high"
}
```